The edit-count metric in Claude for M365, Anthropic's add-in for Microsoft Office apps, counts the edits that Claude makes in Word and is sent to Anthropic with the add-in's other metrics. For an edit to a list, it says which language Office's menus are in. The value is a two-letter code with no region for the languages the add-in lists, and otherwise only `other` or `unknown`. No other metric carries this language value. Usage events leave it out, and so do the traces and logs sent to Anthropic.